A shell variable that stores an ID returned by the Claude API should contain the bare text, free of JSON quote marks. With the Anthropic CLI (`ant`), first narrow the response to one value using a GJSON path, for example `--transform id`. Then ask for string results to be printed unquoted, as jq does, by adding `--raw-output` or its short form `-r`.

```sh
AGENT_ID=$(ant beta:agents create --name "My Agent" --model '{id: claude-sonnet-5-6}' \
  --transform id -r)
```